**Q: My Go function ran and I have its return value. In what form does that go back to Claude, and in which order?**

With the Anthropic Go SDK, the output travels as a tool result block inside a user message. Serialize the value to JSON, wrap it with `anthropic.NewToolResultBlock` using the ID of the tool use block it answers, and collect the results in a `[]anthropic.ContentBlockParamUnion`.

```go
messages = append(messages, message.ToParam())
toolResults := []anthropic.ContentBlockParamUnion{}

// for each tool use block in message.Content:
b, err := json.Marshal(response)
if err != nil {
	panic(err)
}
toolResults = append(toolResults, anthropic.NewToolResultBlock(block.ID, string(b), false))

// once every tool call is handled:
messages = append(messages, anthropic.NewUserMessage(toolResults...))
```

The assistant's entry from `message.ToParam()` goes in first, and the user message carrying the results follows it.